SEP-2640, the Model Context Protocol (MCP) Skills Extension created on 2026-04-23, sets out two questions to settle first if skill archives are reconsidered. One is how to bound host-side unpacking risk, perhaps through a profile admitting no symlinks, no non-regular entries, and a declared uncompressed size. The other is how to keep an archive strictly an optimization and never the sole way to retrieve a skill. An archive would also be required to unpack to exactly the file set enumerated in the skill entry's `resources`.